**Design note: how the MCP Inspector limits who can reach it**

The MCP Inspector web client is backed by a Node server that spawns processes on your machine. Its network defaults follow from that power. It binds `127.0.0.1`, and it accepts requests only from the loopback origins for its port. Both defaults are security boundaries.

**The gap an origin check leaves.** A same-origin `GET /` carries no `Origin` header, so the origin allow-list never sees that request. The page returned there contains the per-launch session token that guards the `/api/*` routes. A DNS-rebinding page could therefore load it and read the token out if nothing else stood in the way.

**The check that closes the gap.** A `Host` header allow-list runs ahead of every route, `GET /` included. A request gets `403` unless its `Host` is one of these:

- `localhost` or a `*.localhost` name
- an IPv4 literal or a bracketed IPv6 literal
- the bind host
- the hostname of an `ALLOWED_ORIGINS` entry
- an entry of `MCP_INSPECTOR_ALLOWED_HOSTS`

The port plays no part in the comparison.

**Changing the bind address.** The Inspector distinguishes between one exposure and all of them. Setting `HOST=0.0.0.0` binds every interface at once, and the Inspector refuses it unless `DANGEROUSLY_BIND_ALL_INTERFACES=true` is also set. Binding a specific non-loopback address needs no opt-in, because choosing one address is a single deliberate exposure.